How much is a cleaned-up page actually saving? A freelance developer building a research assistant asks this while deciding whether to feed web pages to a model raw or trimmed. With the Lyrenth plugin from the Claude marketplace, the answer comes attached to the result. Lyrenth converts a public URL into an AIDocument, its name for clean Markdown with the title, description and structure kept and the navigation and boilerplate stripped. Every read includes a provenance header, which states two things: the token count of the result, and how much smaller it is than the raw page. The developer doesn't have to measure the difference separately. Reading one page with the `read_url` tool and looking at the header shows the size and the reduction for that page.